`credential_already_exists` and `domain_already_exists` are errors that the Claude Tag API returns with status `409`. The first appears when a request adds a Bundle credential that is already present, and the second when it adds a domain entry that is already present. In both cases no duplicate gets created, so repeating the add is safe. The Claude Tag API is a beta feature that only Claude Enterprise organizations can use.